Working through the Claude Cookbook context engineering tutorial (March 20, 2026) in Python, a graduate student named Ahmed finds that his second research run rereads everything, as if the first run never took notes. He had created a new storage object for each run.

The tutorial demonstrates the Claude API's memory tool, which lets an agent save notes in `/memories`. The notebook backs that directory with its `MemoryToolHandler` class. A fresh `MemoryToolHandler()` starts with an empty `/memories`, so the agent has to go back to the source documents. To inherit notes, the follow-up session needs the same instance, passed to the notebook's `run_research_session` helper. `S1_TASK` and `S2_TASK` are the two task prompts.

```python
memory = MemoryToolHandler()

memory_s1 = run_research_session(
    S1_TASK,
    memory_handler=memory,
    max_turns=15,
    label="memory/s1",
)

memory_s2 = run_research_session(
    S2_TASK,
    memory_handler=memory,  # SAME handler as Session 1
    max_turns=12,
    label="memory/s2-with",
)
```